**Q: Can a `role: "system"` entry go anywhere in `messages`, or does order matter?**

Order matters on both sides. A mid-conversation system message in the Claude API, an operator instruction with text content placed in `messages`, has these placement rules:

- **What precedes it:** a `role: "user"` message, or an `assistant` message that ends in server-tool use.
- **What comes next:** nothing, because it is the last entry in `messages`, or else an `assistant` turn.

A sequence of user, system, assistant is therefore valid, and so is user, system at the end of the array. The sequence user, system, user breaks the second rule. These messages exist only on supporting models and platforms; Claude Opus 5 supports them with no beta header, and Claude Sonnet 5 doesn't.